Identity in Claude Enterprise is centralized in a single top-level container per tenant. Organizations of two kinds link to it: the claude.ai kind for chatting and storing content, and the Claude Console kind for managing Claude API workloads. The Compliance API calls this container the parent organization. If a Claude Console organization lacks one, it is termed standalone, falls outside any Enterprise tenant, and authenticates to the Compliance API with Admin API keys.